**An old in-progress marker that blocks every summary attempt**

A build job launched through an async tool completed long ago, yet each attempt to have Claude summarize the conversation gets a 400 error. Sending the same `messages` to the token counting endpoint with `compaction` set fails too. On-demand compaction, a beta Claude API feature, rejects a request while its history still includes the result that was recorded during the job. The entry to look for is a `tool_result` block whose `status` is `"running"`.